**Our company is moving to Claude Enterprise and claimed our email domain. I assumed I could keep my personal account on the side, or at least try moving my data and switch back if I don't like it. Right?**

Neither is possible. Once the domain is claimed, a personal Claude account on that domain can't coexist with the Enterprise workspace. You choose between "Bring what you can," which moves existing data into the organization's workspace, and "Start fresh," which moves nothing.

Treat both as final. Data transferred to the organization's workspace can't be moved back to a personal account, and Start fresh can't be undone either. Organizations with HIPAA readiness or customer-managed encryption keys (CMEK) turned on have only the Start fresh option.